**Too many tags, or a badly formed request**

Two limits apply when tagging projects through the Claude Admin API (project tags are in beta): one on tag keys in a request, and one on tags on a project. Breaking either gets the request rejected, as does sending a malformed body or a malformed query parameter. None of these faults is named by a code. They all surface as a `400` error with no error code, which makes them the first things to review on seeing one.